**Microsoft Entra ID with a Claude apps gateway**

Microsoft Entra ID signs developers in to a Claude apps gateway from Claude Code when `oidc.issuer` is set to:

```
https://login.microsoftonline.com/<tenant-id>/v2.0
```

Matching developers by group works in two ways. You can add a groups claim to the app registration; if Entra emits group Object IDs, as it does by default, use those IDs in `managed.policies.match.groups`. Or, for human-readable names, you can define and assign App Roles and set `oidc.groups_claim: roles`.